**Falling back from Fable 5 to Opus 4.8 in Python client code**

To have refused Claude Fable 5 requests retried on Opus 4.8 by your own client rather than by the server, a single setup step is enough in the Anthropic Python SDK. Build the client with a `middleware` list that holds a `BetaRefusalFallbackMiddleware`, and hand it the chain of fallback models, here only `claude-opus-4-8`. Beta headers do not have to be added request by request after that. An app that also wants to send server-side `fallbacks` requests needs a separate client instance without this middleware, because the two are mutually exclusive.

```python
from anthropic import Anthropic, BetaRefusalFallbackMiddleware

fallback_chain = [{"model": "claude-opus-4-8"}]
client = Anthropic(middleware=[BetaRefusalFallbackMiddleware(fallback_chain)])
```